**Are `name` and `description` in an Agent Skill just labels for humans?**

*I assumed they were for my own bookkeeping, so I put a couple of vague words in and spent my effort on the instructions.*

They are among the most important parts of the Skill. Claude uses the `name` and `description` metadata when it determines whether to trigger an Agent Skill for the current task. At startup only that metadata is pre-loaded for every Skill, and Claude reads the `SKILL.md` instruction file once the Skill becomes relevant. Your careful instructions therefore depend on those two fields to get read.

Write them so that two things are clear: what the Skill does, and when it should be used. A description for a PDF Skill, for example, should state the PDF tasks it performs and the situations that call for it.